`session.error` is the event a Claude Managed Agents session emits when a web tool's configuration fails a second validation. Settings for `web_search` and `web_fetch` are checked at create or update time, and the session checks them again when it first initializes the tool. If a setting that was accepted earlier has since stopped being valid, the session emits the error and moves to `idle`. It makes no retry of its own.